**How to build a HubSpot CRM search request**

These steps follow the endpoint reference of the hubspot-api skill, which ships in the hubspot plugin of Anthropic's claude-tag-plugins repository.

1. Start from the endpoint and its body, in which every field is optional:

```
POST /crm/v3/objects/{type}/search
{filterGroups?, sorts?, query?, properties?, limit?, after?}
```

2. Decide whether `query` reaches the field you need, since it covers a set of default searchable properties. For contacts these are `firstname`, `lastname`, `email`, `phone`, `hs_additional_emails`, `fax`, `mobilephone`, `company` and `hs_marketable_until_renewal`. Companies are matched on `name`, `domain`, `website` and `phone`. Deals use `dealname`, `pipeline`, `dealstage`, `description` and `dealtype`, and tickets use `subject`, `content`, `hs_pipeline_stage`, `hs_ticket_category` and `hs_ticket_id`.

3. Choose filter operators. Comparisons use `EQ`, `NEQ`, `LT`, `LTE`, `GT` and `GTE`. `BETWEEN` needs `value` and `highValue`. `IN` and `NOT_IN` take `values: [...]`. Presence is tested with `HAS_PROPERTY` and `NOT_HAS_PROPERTY`. `CONTAINS_TOKEN` matches whole words and allows `*` as a prefix or suffix wildcard, and `NOT_CONTAINS_TOKEN` is also available. Write dates as ISO-8601 or epoch milliseconds.

4. Lowercase the values given to `IN` or `NOT_IN` on a string property. Otherwise they match nothing, and the failure is silent.

5. Add one sort of the form `{propertyName, direction}`, and keep `limit` at 200 or below.

6. Check the limits. Search has filter caps (5/6/18), a ceiling of 10,000 results and an eventual-consistency caveat. Operation 6, Search records, in the skill's `SKILL.md` explains these along with AND/OR semantics.